# Decision guide for Claude Team owners: accept the new projects or keep them off

The new version of Claude projects is in public beta on Team plans, where Owners and Primary Owners control it. Two default dates frame the decision.

- **December 1, 2026:** Chat and Cowork unified, found in Organization settings > Capabilities, turns on by default on Team plans unless an admin chose "Keep disabled."
- **December 9, 2026:** the new version of projects starts turning on by default in eligible Team organizations unless an Owner or Primary Owner keeps it off.

**If you want the new projects,** confirm both requirements: Chat and Cowork unified, and Claude Code cloud sessions. If an admin kept Chat and Cowork unified disabled, it has to be turned on, because projects need it.

**If you want them off,** an Owner or Primary Owner clicks "Keep disabled" before December 9, 2026.

Three points bear on the choice.

*Cost.* Prices don't change on Team or Enterprise plans. Use is billed by where the project was created: as Cowork from the Chat tab, or as Claude Code from the Code tab. Spend limits and admin model settings apply to projects.

*Exports.* Data exports don't include the new version of projects yet.

*Turning it off later.* When Projects is off, existing projects on the new version are read-only, except for some early access users. Scheduled tasks in those projects stop.